**Three steps to restart a thread without earlier reasoning**

To give a conversation on a message thread (beta) new `system` or `tools` values and leave its reasoning blocks behind, work from the SDK thread helper's settings:

1. Take the helper's `params`.
2. Delete every `thinking` and `redacted_thinking` block from `messages`.
3. Create a new thread from the result, with the new values.

Those blocks can cause a 400 after such a change on Claude Opus 5.6 and 5.5, Claude Sonnet 5.6 and 5.5, Claude Haiku 5.5, Claude Fable 5.2 and 5.1, and Claude Mythos 5.2 and 5.1. The shortcut that does not work is `fork`, which retains them.